sounddevice is the Python package that the WebSocket streaming script in the ElevenLabs <> Claude cookbook uses for real-time microphone recording, and the cookbook also uses it to test a microphone setup. The test is a single shell command that imports the package as `sd` and prints the result of `sd.query_devices()`:

```bash
python -c "import sounddevice as sd; print(sd.query_devices())"
```

The cookbook, part of anthropics/claude-cookbooks, lists it with its microphone permission fixes.